**We're pinned to one model and can't switch, but the API answers `does not support async tools`. Is the conversation lost?**

You can keep both the model and the conversation. This Claude Messages API 400 error has two fixes: move the request to a model that supports async tools, or stay on your model and stop using async tools.

For the second fix, end each running call, replace each async call's first result in `messages` with one final result, and remove the late results that followed it. Then remove the wait tool from `tools`, along with any `tool_addition` or `tool_removal` block that refers to it. The prompt cache is invalidated from the start, and with thinking blocks the edits can fail the prefix check. On a message thread, replay the edited conversation in a new create request.